Nadia teaches evening classes in web design, and she keeps struggling to put a visual preference into words for Claude. She knows what she wants once she sees it, yet her typed descriptions run long and still miss.

The playground plugin in the GitHub repository anthropics/claude-plugins-official is meant for this case, especially when the input space is large, visual or structural and hard to express as plain text. It creates interactive HTML playgrounds. A playground is a self-contained, single-file explorer with interactive controls on one side, a live preview on the other, and a prompt output at the bottom with a copy button.

Nadia adds the plugin to her Claude Code configuration to enable the playground skill. She then adjusts the controls, explores the result visually, and copies the generated prompt back into Claude.